**My eval prompts are long, so I planned to store just the first line in each result. Also, how do I get cases grouped by topic instead of difficulty?**

Store the whole thing: the hill-climbing report for a Claude-powered app displays the `prompt` field of each `results.jsonl` row, so that field should contain the full prompt text.

Grouping depends on the order of `tags`. The list is ordered, and `tags[0]` is the primary grouping key. To group by topic, put the topic first:

```json
{ "prompt_id": "case_17", "prompt": "...full prompt text...", "tags": ["topic-a", "hard"] }
```

Written as `["hard", "topic-a"]`, the same row would have `hard` as its primary grouping key.